`anthropic-managed-agents-agent-id` is one of up to three ID headers on a model call from a self-hosted Claude Managed Agents server to the Claude API, and it identifies the agent of the session being served. Its companions are `anthropic-managed-agents-session-id`, for the session that the call serves, and `anthropic-managed-agents-environment-id`, for that session's environment. They let Anthropic attribute usage at each of those levels. The server offers no setting that disables them.